**Briefing: Matillion and Claude**

*The company.* Matillion is a large software company based in Europe. Its product is a data integration platform, which data teams use to build and manage pipelines for AI and analytics. Anthropic's case study of the company says that thousands of enterprises use Matillion for insights, operational analytics and machine learning applications, and it names Cisco, London Stock Exchange Group and Slack among them.

*The customer-facing product.* Maia is Matillion's AI assistant, powered by Claude. A user describes the pipeline they need in plain English, and Maia builds a production-ready version of it. Business analysts can therefore build data infrastructure themselves, where the work previously called for specialized engineering expertise.

*Internal engineering.* Eighty percent of Matillion's own developers adopted Claude Code. In the company's internal surveys, they reported spending 41% less time on pull requests on average. The case study describes a multiplier effect that followed: junior developers handled tasks that would earlier have gone to seniors, and senior developers took on work that only veteran technical leads could manage before.

*Stated plans.* At the time of the case study, Matillion planned to have Maia capture semantic information from data catalogs, existing pipelines and documentation. The aim was for Maia to know each customer's data landscape and business terminology, for example which revenue fields are the true source of truth in a given business context. Julian Wiffen, Matillion's Chief of AI and Data Science, called this "our next challenge" and added, "Anthropic's models will be key to that."